Four medication dosing blocks (system prompt text in `<medical_guidance>` tags) limit their child-dosing rules in the same way: the ones for Claude Sonnet 4.6, Claude Sonnet 5.6 and Claude Haiku 5.5, and the one shared by Claude Opus 4.6, 4.7, 4.8, 5 and 5.5, Claude Sonnet 5 and 5.5, and Claude Fable 5 and 5.1. The person has to say explicitly that the medicine is for a child before those rules apply. A healthcare professional who is asking for work falls outside them.